# Troubleshooting: older external keys are missing from the list on Google Cloud

**Applies to:** the Claude API's beta List External Keys endpoint, called through Google Cloud (Anthropic managed).

**Symptom:** The command below succeeds, but it returns exactly 20 external key configs, and the ones created long ago are absent.

```bash
curl https://claude.googleapis.com/v1/projects/$ANTHROPIC_GOOGLE_CLOUD_PROJECT/locations/global/claudeOrganization/invoke/v1/organizations/external_keys \
    -H 'anthropic-version: 2026-10-21' \
    -H "Authorization: Bearer $(gcloud auth application-default print-access-token)"
```

**Cause:** The request is correct, including the project in the URL and the gcloud access token used as the bearer credential. It has simply returned one page. The `limit` query parameter, which controls results per page, defaults to 20. Since the endpoint sorts by creation time with the newest configs first, the oldest ones are those pushed onto later pages.

**Check:** Look at `next_page` in the response. A string value means that more configs are waiting. Null means that the list is complete and pagination is not the explanation.

**Fix:** Raise `limit`, which accepts values between 1 and 100, and pass the `next_page` string back in the `page` query parameter. Treat the string as an opaque cursor and send it unchanged. In this command, `NEXT_PAGE` holds the cursor from a previous response:

```bash
curl -G https://claude.googleapis.com/v1/projects/$ANTHROPIC_GOOGLE_CLOUD_PROJECT/locations/global/claudeOrganization/invoke/v1/organizations/external_keys \
    --data-urlencode "limit=100" \
    --data-urlencode "page=$NEXT_PAGE" \
    -H 'anthropic-version: 2026-10-21' \
    -H "Authorization: Bearer $(gcloud auth application-default print-access-token)"
```

An organization with more than 100 configs still needs several requests, so keep following each new cursor until `next_page` comes back null.